**Long permission warnings on stderr in an interactive Claude Code session**

Older interactive Claude Code sessions wrote complete permission rule warnings to stderr, such as `Permission deny rule "Bsh" matches no known tool — check for typos.` or one saying a rule "is not matched by file permission checks". Newer interactive sessions display a compact row under the startup banner for deny and ask rules, like `⚠ Deny rule Bsh matches no tool · check for typos`. The stderr behavior in interactive sessions belongs to versions before v2.1.305.